**Can I get money back for the monthly API credits in my Claude plan?**

*My Claude Max plan includes API credits every month and I hardly touch them. Can I have the unused ones refunded, or save them up for a bigger project later?*

Neither option is available. The monthly API credits included with Claude Max, Ultra, and Team plans come with the plan and aren't purchased, so they can't be refunded. They also expire at the end of each billing cycle, which means an unused amount doesn't build up for later. If you have API work to do, use each cycle's credits within that cycle. These included credits are different from usage credits, which you buy yourself.